The incident.io connector, as described in its Claude marketplace listing, lets users browse their incident.io catalog, query telemetry, and run structured operational reviews. The telemetry comes from connected observability tools. These three capabilities appear in the listing alongside incident handling and organization-wide analysis, as part of managing an incident.io workspace from one place.